# Design note: a command menu for a chat app on the TypeScript Claude Agent SDK

**Goal.** Users type `/<name>` in a chat box, and the app forwards the text as the prompt to `query()`. The app should offer a menu of valid names.

**Where the menu comes from.** The SDK can dispatch commands that work without an interactive terminal, and each session announces its own set. The system message with subtype `init` carries them in `slash_commands`:

```typescript
import { query } from "@anthropic-ai/claude-agent-sdk";

for await (const message of query({
  prompt: "Hello Claude",
  options: { maxTurns: 1 }
})) {
  if (message.type === "system" && message.subtype === "init") {
    console.log("Available commands:", message.slash_commands);
  }
}
```

A Python port would test `isinstance(message, SystemMessage) and message.subtype == "init"` and read `message.data["slash_commands"]`. The list blends built-ins, bundled skills, user-invocable skills and `.claude/commands/` files. It excludes `/theme`, `/terminal-setup` and other commands that need a terminal. If the session configures MCP servers, MCP prompts can be exposed as commands too.

**Names outside the menu.** Two outcomes differ in cost:

- A built-in Claude Code command that the session lacks, such as `/theme`, yields the result `/theme isn't available in this environment.` and uses no model turn.
- A name that matches nothing in the session and no built-in goes to Claude as a normal message, with a note that the command didn't run. The query doesn't fail, it spends a model turn, and it returns Claude's reply. Before Claude Code v2.1.274, the result was `Unknown command: /<name>` with no model turn.

**Decision.** The app compares typed names with `slash_commands` before sending, because on v2.1.274 or later a mistyped command produces an ordinary reply and no failure to detect.